**lockedEffortLevel**

`lockedEffortLevel` is a Claude Code managed setting that locks one effort level for an entire organization. An admin adds it to the managed settings file, `managed-settings.json`, with the level that everyone should use as its value. This example sets the level to `high`:

```json
{
  "lockedEffortLevel": "high"
}
```

The setting has a version condition: the lock works in Claude Code 2.1.340 and later. Anthropic announced it in the Claude changelog on Dec 8, 2026.